**Q: I'm on Windows. I installed `ant` in WSL and logged in fine, but a script I launch from PowerShell doesn't pick up my Claude sign-in. What did I miss?**

The script is running on the wrong side. When you sign in with the `ant` CLI inside Windows Subsystem for Linux (WSL), your code has to run inside WSL too, so that it finds the sign-in. Launch the script from your WSL shell.

Your installation approach was right. On Windows, the CLI can be installed within WSL using the curl command, followed by the sign-in:

```bash
curl -fsSL https://platform.claude.com/install/ant.sh | sh
ant auth login
```

With the sign-in and the code both in WSL, the Claude SDK can locate the stored access token.